# Review: a change that adds the Tasks extension to an MCP client

A contributor to a Model Context Protocol (MCP) client proposed support for Tasks (`io.modelcontextprotocol/tasks`), the official extension for asynchronous execution of long-running operations. The change description read:

> I read the Tasks specification and implemented its client requirements. The client announces Tasks support on its first request only, then uses Tasks with every server it connects to.

The reviewer measured this against the four steps for adding an extension to an MCP client: review the specification, declare support and read the server's extensions, implement the protocol requirements, and update the MCP Extension Support Matrix by pull request.

**Steps 1 and 3 are covered.** The specification was reviewed and the requirements were implemented.

**The declaration is sent too rarely.** A client's capabilities travel with each request. They go in the request's `_meta`, under `io.modelcontextprotocol/clientCapabilities`, and extension support is stated in that object's `extensions` field. Please include it in every request and not just the first.

**The server is never consulted.** Extensions are always opt-in, and a client may use one only when the server has declared it too. The server's list is the `extensions` value in its `server/discover` response. Please read it, and use Tasks only with servers that declare Tasks there.

**Step 4 is still open.** The Extension Support Matrix, which shows the official extensions each client implements, is maintained by the community. Once the two fixes above are in, open a pull request that updates the matrix so this client's Tasks support appears in it.